**Skipping `setup.force` when correcting an MCP tunnel**

Not every Kubernetes install of a Claude Enterprise MCP tunnel uses `helm upgrade` with `--set setup.force=true` to rerun setup after its stored domain has been removed. Where Argo CD deploys the tunnel, you leave `setup.force` out and trigger a full sync straight away. Earlier in the same correction, automated sync is turned off, and `setup.skip` is recorded and set to `false`. Release 3.0.0 is the earliest on which a research preview tunnel is covered.